**Q: Drive API export options for Slides, Drawings and Apps Script? And can I look them up programmatically?**

The Google Drive API v3 reference in the google-drive-api skill (Anthropic's claude-tag-plugins repository) gives these `mimeType` values for `files.export`, the endpoint that converts a Google Workspace file to another format.

Google Slides export to `text/plain`, `application/pdf`, `application/vnd.oasis.opendocument.presentation` or `application/vnd.openxmlformats-officedocument.presentationml.presentation` (.pptx). Drawings export to `image/png`, `image/jpeg`, `image/svg+xml` or `application/pdf`. Apps Script projects have a single listed target, `application/vnd.google-apps.script+json`.

You can also ask the API for the allowed export formats live, by requesting the `exportFormats` field from the `/about` endpoint:

```
GET https://www.googleapis.com/drive/v3/about?fields=exportFormats
```